**I've spent a lot of time digging through meeting transcripts and stitching tools together to get answers. With Zoom Agentic Search I'd still have to work through the raw transcripts first, wouldn't I?**

No. The Claude Marketplace listing for Zoom Agentic Search, an AI enterprise search product powered by Claude, presents it as a replacement for that routine. Instead of analyzing raw transcripts or chaining together multiple tools, you put your question directly to Claude and get back a synthesized response. The listing names four kinds of context that feed the response: your latest meeting summaries, your work conversations, your documents and your connected data sources. The question and the answer both stay within Claude.